A volunteer coordinator is about to print a sign-up form that Claude filled in. The PDF had no fillable fields, so the text was placed by coordinates, and the fill command has finished. She wants to know that each name landed on the right line.

FORMS.md, in the pdf skill of Anthropic's anthropics/skills repository, makes this check the last step, "Step 4: Verify Output". Claude is told to convert the filled PDF to images and verify the text placement:

`python scripts/convert_pdf_to_images.py <output.pdf> <verify_images/>`

Here `<output.pdf>` is the filled form and `<verify_images/>` is the directory that receives one PNG per page. If text turns out to be mispositioned, FORMS.md lists what to check for the approach that produced the coordinates.